A finance analyst, Greta, is going through her company's AI spending and asks an engineer whether a certain agent on Amazon Bedrock runs in the quicker, more expensive mode.

The engineer can check with `anthropic_beta_bedrock_agent`, the data source in the public beta Anthropic Terraform provider that retrieves a Managed Agents agent on Amazon Bedrock. Its `model.speed` attribute is the inference speed mode, and the available values are "standard" and "fast". The default is `standard`. The `fast` mode provides significantly faster output token generation at premium pricing.

```hcl
output "speed_mode" {
  value = data.anthropic_beta_bedrock_agent.billing.model.speed
}
```

If the output reads "fast", Greta has found an agent on premium pricing. Not all models support `fast`, and an invalid combination of model and speed is rejected at create time.